`/meeting-webhook` is the POST route of the webhook handler shown as an advanced multi-skill integration in the Zoom plugin's LLM-powered Team Chat bot use case (anthropics/knowledge-work-plugins on GitHub). It subscribes the bot to Zoom meeting events so that users can be notified in Team Chat. The handler reads `event` and `payload` from `req.body`, acts when `event === 'meeting.started'`, and finishes with `res.status(200).send()`. Its outline, with the notification call left out:

```javascript
app.post('/meeting-webhook', (req, res) => {
  const { event, payload } = req.body;
  
  if (event === 'meeting.started') {
    // Notify in Team Chat
  }
  
  res.status(200).send();
});
```